**Q: Writing to the prompt cache cost the same as normal input when Claude Fable 5.1 launched, didn't it?**

No, cache writes were priced above regular input. Claude Fable 5.1's launch prices, in USD per million tokens, were:

| Token type | Launch price |
| --- | --- |
| Input | $10 |
| 5-minute cache write | $12.50 |
| 1-hour cache write | $20 |
| Cache read | $0.25 |
| Output | $50 |

Storing a prompt prefix for five minutes cost $2.50 more per million tokens than plain input, and storing it for an hour cost twice the input price. Reading it back was the cheapest line. The $0.25 read price belongs to Claude Fable 5.1, because cache read prices differ from model to model.